**How to install the TRES Finance plugin and connect it**

The TRES Finance plugin for Claude Code covers blockchain accounting workflows, ledger management and transaction analysis, and it is released under the MIT license.

1. **Add it through the Claude Code plugin system.**

```bash
/plugin marketplace add tres-finance/tres-finance-plugin
```

For local development, load it from a directory instead:

```bash
claude --plugin-dir ./tres-finance-plugin
```

The plugin's files also appear in anthropics/claude-plugins-community, a mirror of the community plugin marketplace. That repository is deprecated and will be archived and then deleted, and its README points users to claude.ai/plugins.

2. **Log in.** The plugin bundles an MCP connector, its link to the TRES Finance MCP server at `https://ai.tres.finance/mcp`. The first time the connector is enabled, a browser window opens so that you can sign in to your TRES Finance account. OAuth handles authentication automatically, so there is no API token to create or paste.

3. **Learn the tools you now have.** The server offers six GraphQL tools for querying and mutating TRES data: `build_query`, `execute`, `get_schema_summary`, `get_viewer`, `validate_query` and `introspect`.

4. **Know where your data goes.** Whatever you exchange with the connector falls under the TRES Finance privacy policy, published at https://tres.finance/privacy-policy/. Separately, the plugin's README says that the plugin gathers no usage telemetry. By its account, the plugin records neither the skills you invoke, nor the MCP tools you call, nor your identity, and it sends no analytics events. The README also says that analytics may return in a future release as an explicit opt-in, announced in the README and the plugin description before shipping.